**Up to five tools per search, and a summary until then**

An agent built on the Claude Agent SDK may start with only a summary of its available tools, with the full definitions kept out of the context window. It searches once a task needs something it hasn't already loaded, and the default result brings in at most five tools, chosen as the most relevant. That pattern of withheld definitions, a summary and on-demand lookups is what happens when tool search is active.